# A run of /amendment-history, from reading to hand-off

The amendment-history skill in the commercial-legal plugin of Anthropic's claude-for-legal repository traces how a contract changed through its amendments. Once the documents are loaded and placed in chronological order, the skill directs Claude through the following sequence.

1. **Read each document in order.** This is Step 2 of the skill, "Read and index". For every document Claude is to extract its type (base agreement, amendment number, addendum and so on), its execution date, its parties, and a list of the provisions it explicitly modified, added or deleted.
2. **Check the parties.** They should match from one document to the next. A newly added party or a changed party name gets flagged.
3. **Build the working index.** The index is assembled before any output is written and drives that output internally. The user is not shown it.
4. **Add the header.** The output inherits the privilege and confidentiality status of the agreement and amendments it was drawn from. Claude is told to prepend the work-product header found under `## Outputs` in `~/.claude/plugins/config/claude-for-legal/commercial-legal/CLAUDE.md` to every output.
5. **Close with options.** The output ends with the next-steps decision tree from that same `## Outputs` heading, customized to what the run produced. Its five default branches are draft the X, escalate, get more facts, watch and wait, and something else. They are a starting point and not a lock-in, and the lawyer picks among them.
6. **Handle the result with care.** The output is distributed only within the privilege circle and stored where privileged materials live. The header is stripped before any external delivery.